The LegalZoom connector for Claude has three tools whose names concern attorney reviews and documents. Judging by name, `request_attorney_review` covers requesting a review by an attorney, `prepare_document_upload` covers preparing a document upload, and `attach_document_to_attorney_review` covers attaching a document to the review. They are three of the eight tools shown on the connector's Claude marketplace listing, and all three names use underscores.